A crash in the middle of a risk detection check leaves that check in the way of new checks on a self-hosted Claude Managed Agents server. If it began at 9:00 AM, it clears at 5:00 AM the next day, 20 hours from its start. Disabling and re-enabling risk detection won't bring that moment forward. In the meantime, you may find `waits for an open run` in the server log.